A developer reading through the TRES Finance plugin for Claude Code wants to know how suggested consolidation rules get checked before anyone sees them, and whether that check runs in a second agent that needs the rules handed over. It does not. Step 2.5 of the `tres-rollup-rules` skill is a mandatory quality gate in which Claude invokes the `tres-rollup-review` skill once, through the Skill tool. That single call loads the review checks into Claude's own context. The review skill is not a separate agent and takes no arguments, because the candidate rollup rules from discovery in Step 2 are already in context and nothing needs passing. The skill states that this gate is what keeps suggestion quality high and must not be skipped.